Looking for an ID like `org_01JuY4bkwkH1x4PodBJaWmh2` in the tenant attribute of a mapped event will find nothing. On Open Cybersecurity Schema Framework (OCSF) 1.6.0 events built from Anthropic Compliance API Security posture activities, that value is the activity's `organization_id`, and it is kept at `unmapped.organization_id`. The tenant attribute, `metadata.tenant_uid`, carries the UUID instead, for example `91012d09-e48b-438e-a489-1bebfd8fa6f9`, taken without changes from `organization_uuid`.